The model check on `system.message` in Claude Managed Agents looks at one model only, the agent's primary one. This event appends system context mid-session and lands solely on the primary thread, so the models that subagents use are not considered. If the primary model lacks support, as Claude Sonnet 5 does, the event is rejected with a validation error named `model_does_not_support_mid_conversation_system`.